A recipe app generates meal plans with Claude Opus 4.6. Months ago someone added a speed setting to the request template and nobody removed it, since requests kept succeeding. The team is now moving to Claude Opus 5.6 and wants to avoid paying for speed it doesn't need.

The leftover setting is `speed: "fast"`, which requests fast mode. Claude Opus 4.6 can accept it and run at standard speed, which is why it can sit unnoticed in older code. Claude Opus 5.6 treats it differently. Where Claude Opus 5.6 has fast mode, those requests are billed at premium prices. Where fast mode isn't available, they return an error.

To stay at standard speed on the Messages API, the team removes `speed` (`Speed` in the C# and Go SDKs), along with the `fast-mode-2026-02-01` beta header if the code sends it.